Who renews the certificate? At a translation agency that supplies its own TLS files for the link between Claude Enterprise and a glossary MCP server, the developer assumed the stack would handle it. With the MCP tunnel option "Your own server certificate" on Docker Compose, the deployment runs no setup component and no renewal job, so the agency must renew the certificate before it expires.

Installing the files comes after an Owner has helped add the certificate authority to the tunnel. Check the server certificate and continue only if the check passes. Next, delete the `setup` service from `docker-compose.yaml`. Finally, from the deployment directory, copy the certificate and key into `data/` with mode 0600 and owner 65532:65532:

```bash
sudo install -m 0600 -o 65532 -g 65532 /path/to/tls.crt /path/to/tls.key data/
```

The `mcp-proxy` container mounts both files read-only from there.